Brian Impact Foundation is a nonprofit focused on using technology to solve social problems. Its work takes two forms: it awards grants to nonprofit organizations, and it supports individual innovators through fellowships. Anthropic's customer case study on the foundation lists its company size as small, its location as Asia Pacific, and the product it uses as the Claude Platform.